In the `code-migration` skill of the Claude Code Migration Kit, a judge is something that runs against both the old and the new code through the public surface. After feasibility is signed off, Claude must confirm that one exists. The skill says: "Never start Step 1 without a judge — there's no exit condition without one." An existing test suite that is public-surface, or already written in a third language, is the judge and gets carried to Step 6, the behavior-matching step.